The QuickDesign skill separates two kinds of intent that can lie behind a zero-result search in Spy Brands, QuickDesign's competitor ad library. An ad-seeking request, such as "get me ads from X", is blocked by the missing brand, so Claude moves on to confirming and adding it. An exploratory search, such as "is X in the library?", gets a report of the miss, with adding offered as one option and not pushed. In neither case may Claude add the brand without the user's confirmation.